Landscape, house style and the severity vocabulary map are three groups in the practice profile of Anthropic's litigation-legal plugin (claude-for-legal repository). Landscape lists regular adversaries, friendly and unfriendly venues, judges to know and standing relationships with outside counsel, abbreviated OC. House style covers brief style, declaration format, the demand letter template, deposition outline structure and the legal hold template. The severity vocabulary map records how the user translates severity labels across client, internal and court-facing outputs.